# The `computer_20251124` Tool Definition in the Beta Messages API

The beta version of the Claude Messages API (`POST /v1/messages`) describes each tool as a JSON object, and one such object, `BetaToolComputerUse20251124`, defines a version of the computer use tool. Four fields must be present. The `type` is the fixed string `"computer_20251124"`, the `name` is the fixed string `"computer"`, and two numbers, `display_width_px` and `display_height_px`, state the display's dimensions in pixels.

```json
{
  "type": "computer_20251124",
  "name": "computer",
  "display_width_px": 1280,
  "display_height_px": 800,
  "enable_zoom": true,
  "allowed_callers": ["direct"]
}
```

The values 1280 and 800 are only an illustration. The last two lines of the object are optional.

`enable_zoom` is a boolean. It decides whether the tool includes an action that captures a zoomed-in screenshot of the screen.

Six further optional fields complete the definition:

| Field | Type |
|---|---|
| `allowed_callers` | array of strings from a fixed set |
| `cache_control` | `BetaCacheControlEphemeral` or null |
| `defer_loading` | boolean |
| `display_number` | number or null |
| `input_examples` | array of maps |
| `strict` | boolean |

The strings permitted in `allowed_callers` are `"direct"`, `"code_execution_20250825"`, `"code_execution_20260120"` and `"code_execution_20260521"`. Since the field is an array, a definition may list several of them together. The text editor tool versions `text_editor_20250124` and `text_editor_20250429` accept the same four values in their own `allowed_callers` field, so a developer who knows the list for the computer tool knows it for those editors as well.